So that an enterprise buyer knows what a certified person was tested on, Anthropic matches each credential to a particular role. The exams are supervised, require identity verification, and come from subject matter experts, among them Anthropic's Applied AI team, who designed them to reflect real field work. On that basis Anthropic presents the Claude Certification Program as proof of validated capability and not of attending a course.